To keep an agent's unsynced memory edits when a self-hosted Claude Managed Agents worker (beta) must go down mid-session, let it finish its cleanup. Killing the process prevents that, which costs you the edits and leaves the memory store directories behind on disk. Either of the orderly routes uploads new and changed files and clears those directories, with one gap: neither passes the agent's deletions to the store. The two routes are a graceful stop of the worker and stopping the session's work item.